Fifteen apps for use outside of work became connectable to Claude on April 23, 2026, and Anthropic said further additions would follow. Two of them came from Intuit (Credit Karma and TurboTax), and both Uber and Uber Eats were included. The others were AllTrails, Audible, Booking.com, Instacart, Resy, Spotify, StubHub, Taskrabbit, Thumbtack, Tripadvisor and Viator. Together they made up Anthropic's launch set of Claude connectors for everyday life.